Students on a coding-bootcamp platform keep pushing fixes after the deadline. The grading agent should see each project exactly as it stood at submission, and asking it in the prompt to switch commits feels fragile.

A `github_repository` resource in a Claude Managed Agents session (beta header `managed-agents-2026-04-01`) mounts a repository, and its `checkout` field decides which code is there. To pin an exact commit:

```json
"resources": [
  {
    "type": "github_repository",
    "url": "https://github.com/owner/repo",
    "authorization_token": "ghp_...",
    "checkout": { "type": "commit", "sha": "..." }
  }
]
```

The platform fills `sha` with the commit it recorded at the deadline. For practice feedback on work in progress, `{"type": "branch", "name": "main"}` picks a branch by name instead. When `checkout` is omitted, the repository's default branch is used. Both `url` and `authorization_token` are required.